**What counts as "having an eval" already? All I've got is a spreadsheet and a script.**

*I'm about to rewrite the prompt in my Claude-powered invoice classifier and want a before-and-after number.*

You have two of the three pieces. An eval for a Claude app consists of input examples, a way to run the app on each input, and a way to grade each output. Take inventory first: test cases (an informal spreadsheet qualifies), a grader or scoring function, and a harness or script that runs the app over inputs. Reuse whatever exists and build only what is missing, which in your case is the grader. Before writing any code, state which pieces are being reused and which are being added. Audit the spreadsheet's cases too before deciding how far to rely on them.